Boundary and business records for New York City have their own tools in one Claude marketplace plugin. Three names concern boundaries: `akil_boundary_facts`, `akil_boundary_shape` and `akil_boundary_activity_summary`. Two concern businesses, `akil_business_licenses` and `akil_business_location_context`, and there is also `akil_alcohol_proximity_summary`. The plugin that lists them all is Akil — New York City.